**Q: I'm new to Linux admin work. My install of the Claude Desktop offline `.deb` got cut off partway. Can I leave it for next week?**

It's best to fix it now. After an interrupted install from a `.deb` file, `apt` installs nothing else on that device until the install is completed, and that includes Ubuntu's security updates. The machine stops receiving those updates for as long as you wait.

To recover, run the same install command again from the folder that holds the file. If you used the usual command for the Claude Desktop offline package, that is:

```bash
sudo apt install ./claude-desktop-offline.deb
```